**Can the editor's input fields be redefined?**

A developer might want to rename `old_str` or change the inputs that Claude sends when it edits a file through the Claude API text editor tool. That isn't possible, because the shape of those inputs lives inside Claude's model and can't be modified. The same property removes a task: where other tools need an input schema from the developer, this one needs none, as this Messages API definition for Claude 4 and later models shows.

```json
{"type": "text_editor_20250728", "name": "str_replace_based_edit_tool"}
```

A tool that works this way is called a schema-less tool.